A bench researcher, a computational scientist and a clinical scientist may do very different daily work, but if they work in the life sciences, the same Claude Academy course is written for all three. It also suits those who are new to AI, since prior AI experience is not a requirement. That course is AI Fluency for Scientists, currently in beta.